**A colleague at my company already has self-hosted Claude Managed Agents, but my Claude Console login shows nothing about it. Do I have to file a separate request?**

That depends on your organization membership. Self-hosted Claude Managed Agents is available on request, and the request goes to your Anthropic account team. If you already belong to a Claude Console organization that has access, sign in at https://platform.claude.com and switch to that organization. So first check whether you're a member of the organization your colleague uses and are simply signed in to a different one. If none of your organizations has access, contact your Anthropic account team and ask for it.